# Lecture notes: truncated, discarded, or declined output from the Claude Messages API

A successful Messages API response can still be something other than a finished answer. The `stop_reason` field separates several such cases, and each is handled differently.

**Truncated.** Two values carry the instruction to treat the response as truncated. `model_context_window_exceeded` appears when the response filled the model's context window. `server_timeout` is a beta value: the API ended a request with Resumable Messages enabled at or before its server timeout. For this one, inspect `stop_details.resumption` and resume the turn when its type is `available`.

**Discarded.** `schema_enforcement_failed` is rare and means that the output doesn't match your schema. Drop the whole response. Any tool calls inside it must be left unexecuted.

**Declined.** `refusal` means that Claude declined to respond. The field to read is `stop_details`, and the next move is a retry on a fallback model.

**Stopped on request.** For contrast, consider a request with `stop_sequences=["END", "STOP"]`. When Claude emits one of them, `stop_reason` is `"stop_sequence"`, and a second response field, itself named `stop_sequence`, reveals which one fired. Like `stop_details`, it is a companion field that adds detail to the stop reason.

**The beta exception.** With Resumable Messages, one turn can span several requests. Once a request enables the feature, five values are handled by the Resumable Messages steps and not by the standard steps and samples: `max_tokens`, `tool_use`, `pause_turn`, `refusal` and `model_context_window_exceeded`. Two of the values in these notes, `refusal` and `model_context_window_exceeded`, are on that list, so confirm whether the feature is on before applying the standard handling to them.